**Who at Anthropic covers financial services, and what was their take on the Millennium work?**

Belinda Neal, Managing Director, Financial Services, at Anthropic, spoke about it in the August 2026 announcement of Millennium's digital risk analyst. "Financial services requires AI that people can trust in complex, demanding environments," she said. Neal noted that Millennium had been an early adopter of Claude and Claude Code. Looking ahead, she said Anthropic's work with Millennium's risk teams will show how AI can inform the analysis that the firm's risk managers make every day.